**Add under Skills in Claude Desktop for Claude for Government**

Add, found under Skills, is how a user creates their own skill in Claude Desktop connected to Claude for Government, either by writing one or by uploading one. A skill teaches Claude one task the user's way. The option works only if the organization allows it. The new skill appears in the user's list and stays on that computer. When the user later asks for something the skill covers, Claude can load it on its own.